**The Google Cloud project I want to link has a data retention exemption, not ZDR. So I don't need to talk to Anthropic first, do I?**

You do. An exemption is one of three data retention situations that call for contacting your Anthropic account team before you link a cloud account, which is how you prove that you administer the account so your Anthropic programs can apply to Claude use there. The three are:

1. The account already has zero data retention (ZDR).
2. The account already has a data retention exemption.
3. Your organization offers its end customers ZDR.

Any one of them is enough, and yours is the second. Setup also starts with a step to check for reasons to wait.